A mechanism for saving the full response is the final piece of a streaming setup in a Claude customer support chatbot. Streaming shows an answer chunk by chunk as it is generated, and the save mechanism keeps the whole text in addition to that live display. It exists so that a user who navigates away from the chat and later returns can still view the reply.